The Claude marketplace listing for the Shippo plugin addresses two audiences: people who run a store and people who just need to send a package. In the listing's own words, "Whether you run a store or just need to send a package, Shippo turns a pile of carrier accounts into one simple conversation."